Worker sync is what can replace a locally changed file from a `read_only` memory store in a self-hosted Claude Managed Agents sandbox (beta), and only under one condition. The file must receive a new version in the store while the worker is still serving the session, after which the next sync overwrites the local file with that version. Otherwise the worker does not restore the file by itself, and later tool calls read the changed content for as long as the worker serves the session.